# Troubleshooting: a Foundry gateway URL from a bootstrap server does not take effect

**Product:** Claude Desktop on 3P (third-party), key `inferenceFoundryBaseUrl`, available since version 2.110.0.

**Symptom:** A bootstrap server, which returns configuration values to the app, delivers the full base URL of a gateway in front of Azure AI Foundry, but the value is not applied.

**Check 1: the origin.** The key is origin-pinned. A bootstrap-delivered URL has to share the origin of `bootstrapUrl`, and Claude Desktop drops it otherwise. A `bootstrapUrl` on `config.example.com` with a gateway on `llm.example.com` fails this test. Setting `bootstrapOidc` lifts the limit. The limit also does not cover a value placed in an MDM profile, the local configuration file or the Enterprise Admin Console.

**Check 2: user approval.** The key is labeled "Consent required," as are `inferenceFoundryResource`, `inferenceFoundryTenantId` and `inferenceFoundryClientId`. A bootstrap value waits for the user's approval unless machine-scoped device management set the server's address. `trustBootstrapDelivery` overrides that default. The three delivery routes named in Check 1 need no approval.

**Check 3: the value.** The string replaces `https://RESOURCE.services.ai.azure.com/anthropic`, so it must include the path. Compare it with what Claude Code would receive as `ANTHROPIC_FOUNDRY_BASE_URL`, because the two are meant to be the same.

**Check 4: the resource name.** A base URL does not make `inferenceFoundryResource` optional. That key is still required and should name the resource behind the gateway.

**Warning:** Use only a gateway or proxy that your organization runs. Each request carries the credential meant for Foundry: the user's Entra ID token, the API key or the helper script's output.